**Multi-line JSON stdout from a Claude Code hook**

Multi-line stdout has a special rule for non-async Claude Code hooks when two or more lines each parse as JSON on their own, the first starting with `{` and the last ending with `}`. It is plain text if no line is a JSON output object that sets a field. If one line is, the whole output is a parse failure, as in this case:

```text
{"note": "checked"}
{"continue": false}
```

Print the object that sets the field with nothing else on stdout.